**Q: I came across something called tres-cost-basis while browsing Claude Code plugins. What is it, and where does it come from?**

A: It is one of the skills in the TRES Finance plugin for Claude Code, the official TRES Finance plugin for blockchain accounting workflows, ledger management and transaction analysis. The plugin is published in the anthropics/claude-plugins-community repository on GitHub, and this skill's instructions are in `tres-finance-plugin/skills/tres-cost-basis/SKILL.md`. The skill describes itself as an end-to-end skill for cost basis work in TRES Finance. That covers managing the cost basis calculation, configuring the costing strategy, handling reevaluations, reviewing financial issues and carrying out related operations.